**We may pause Access Transparency for a few months and come back. Will we get a brand-new log, and do our old checkpoints become useless?**

Neither happens. When an organization stops using Access Transparency, nothing in its transparency log (beta) is deleted. The same endpoints keep serving it, so you can go on reading and verifying it as you did before.

Enabling Access Transparency again continues that same log. Consistency proofs, which show that the current log still extends an earlier signed checkpoint, span the gap, so a checkpoint saved before the pause can be checked against one published after you return.